# Worked example: one long guide, three requests

A writing tool asks Claude Sonnet 5.6 for a 20,000-word guide through the Claude API, with the Resumable Messages beta turned on (`resumption-2026-10-08`). This feature lets one assistant turn span several requests by way of a resumption token.

**Model choice.** Claude Sonnet 5.6 is on the Messages API beta list shared by the Claude API, Claude Models on Google Cloud (Anthropic managed and Google managed) and Microsoft Foundry (hosted on Anthropic). The list also includes Sonnet 5.5 and 5, Opus 5.6, 5.5, 5 and 4.8, Haiku 5.5, and versions 5.2, 5.1 and 5 of both Fable and Mythos.

**Setup.** The tool's requests can't run for 60 minutes, so it shortens the server timeout to get earlier pauses.

**Request 1.** The turn pauses inside a `text` block and returns an `available` token. The tool adds the complete blocks to one `assistant` message.

**Request 2.** The stream restarts the unfinished block from the top, flagging the repeat with `replayed: true`. The screen hides text already shown, while the block is rebuilt from all deltas. The turn pauses again.

**Request 3.** The response stops at `end_turn`. Its `content` goes into the existing `assistant` message, and the user's follow-up is sent without a token.

**Other endings.** Had the last `stop_reason` been `pause_turn`, `server_timeout`, `max_tokens`, `model_context_window_exceeded`, `refusal` or `tool_use`, the tool would apply the feature's rules for that stop reason. After a `refusal`, it would run none of the response's tool calls.